Picking a Claude model for schema-conforming tool calls leaves twenty options. Haiku users have `claude-haiku-5-5` and `claude-haiku-4-5-20251001`, while the Sonnet choices are `claude-sonnet-5-6`, `claude-sonnet-5-5`, `claude-sonnet-5`, and `claude-sonnet-4-6`. Seven Opus models qualify: `claude-opus-5-6`, `claude-opus-5-5`, `claude-opus-5`, `claude-opus-4-8`, `claude-opus-4-7`, `claude-opus-4-6`, and `claude-opus-4-5-20251101`. The rest are `claude-mythos-5-2`, `claude-mythos-5-1`, `claude-mythos-5`, `claude-mythos-preview`, `claude-fable-5-2`, `claude-fable-5-1`, and `claude-fable-5`. All of them support strict tool use, the Claude API feature set with `strict: true` on a tool.